**Plan mode, scheduled tasks, and the first artifact publish**

Plan mode makes Claude Code ask before the first publish of each artifact, the live page it creates on claude.ai. The same approval is required when Claude publishes in a turn that began because a session-scoped scheduled task fired in your session, rather than because you typed a prompt. These checks hold outside `bypassPermissions` mode. In auto mode, the classifier reviews the publish in place of your approval.